After a branch office moved to IPv6, network technician Lena saw that the addresses recorded for those developers by the company's Claude sign-in service didn't match their machines. The proxy in front was set to add the source port to each forwarded address.

That option is a known hazard for the Claude apps gateway. If a proxy appends a port to an IPv6 address without brackets in the `X-Forwarded-For` header, the gateway may read that entry as a different address or not read it at all. The fix is on the proxy: turn off its port option.

The header matters because, when `listen.trusted_proxies` is set in `gateway.yaml`, the gateway trusts `X-Forwarded-For` from the listed frontends and records the real client IP for per-IP rate limiting and audit. Lena disables the port option.